**I'm new to the Agent Battle workshop. My bot answers on my laptop, but the relay status says `"connected":false`. What does that mean, and should I restart right away?**

It means the outbound WebSocket from your bot to the event server is down. That connection is how the cloud agent reaches your bot. The `cwc-fix` command in anthropics/cwc-workshops points to the `[relay]` lines in the bot's log:

```bash
grep '\[relay\]' /tmp/mc-bot.log 2>/dev/null | tail -10
```

Lines reading `reconnecting in Ns` show that the bot is already retrying, so a restart can wait. Confirm the event server is up with `curl $EVENT_URL/api/config`, and if it is, give the bot about 30 seconds. Run `./setup.sh --restart` if the connection is still down after that.